Full, partial or no network access: any of these three outcomes is possible for the same Skill, and the deciding factor is how user or admin settings are configured. The surface with this variable behavior is claude.ai. It stands apart from the other places where Agent Skills (reusable, filesystem-based resources that give Claude domain expertise) run, since the Claude API gives Skills no network access and Claude Code gives them full access.